`@zoom/meetingsdk` is the NPM package that provides Zoom Meeting SDK Web Component View, the embeddable, Promise-based Zoom meeting UI. The Component View skill in the partner-built Zoom plugin, part of Anthropic's knowledge-work-plugins repository, installs it with the `--save` flag and then imports `ZoomMtgEmbedded` from the package's `embedded` path.

```bash
npm install @zoom/meetingsdk --save
```

```javascript
import ZoomMtgEmbedded from '@zoom/meetingsdk/embedded';
```